Data stays in place and earlier reads stand when you shut off your own key for a Claude Platform workspace. What changes is decryption and traffic. Within about an hour of disabling, Anthropic can't decrypt what the key protects, though a small set of records sits outside it. Provided the key had taken effect, the workspace's requests begin to fail, with a lag of up to an hour. These are the results of revoking or disabling a customer-managed key (CMEK).